**Pull request: add a failure path for `make_file` input (Claude API, Python)**

**Why.** Our `make_file` tool sets `eager_input_streaming` to `True`, so Claude's input fragments reach us without server-side validation. We join the `partial_json` fragments per block in `tool_inputs`, keyed by `event.index`, and until now called `json.loads` with no guard. Valid JSON is not guaranteed in this mode, so one bad input crashed the loop.

**Change 1: guard the parse** in the `content_block_stop` branch. `tool_use_id`, `results` and `ready` are our own variables.

```python
raw_input = tool_inputs[event.index]
try:
    parsed = json.loads(raw_input)
except json.JSONDecodeError:
    results.append(invalid_input_result(tool_use_id, raw_input))
else:
    ready.append((tool_use_id, parsed))
```

**Change 2: build the error reply.**

```python
def invalid_input_result(tool_use_id, raw_input):
    return {
        "type": "tool_result",
        "tool_use_id": tool_use_id,
        "is_error": True,
        "content": json.dumps({"INVALID_JSON": raw_input}),
    }
```

The wrapper has the single key `INVALID_JSON` and is serialized to a string. `json.dumps` builds it because poem text is full of quotes, and string concatenation would leave those and other special characters unescaped. The block sent to Claude has this shape, with `content` as a string:

```json
{
  "type": "tool_result",
  "tool_use_id": "toolu_01A09q90qw90lq917835lq9",
  "is_error": true,
  "content": "{\"INVALID_JSON\": \"<the unparseable input you received>\"}"
}
```

**Notes for reviewers.**

- Long files can exhaust the token limit. When the stop reason is `max_tokens`, a parameter may have been cut off partway, and the options are a retry with a higher `max_tokens` or a repair of the partial input. The caller checks the stop reason after the stream ends, and this PR chooses the retry.
- A strict tool call whose block stays open must not receive this error reply. Such a call is omitted from the next request altogether.